The income statement template in Task 2 (Financial Modeling) of the initiating-coverage skill, from Anthropic's financial-services repository, follows a set order. It begins with total revenue, total COGS (cost of goods sold) and gross profit. Operating expenses come next, then EBITDA and EBIT. Below those sit interest expense, interest income and other income/(expense), followed by pre-tax income, income tax and net income. Shares outstanding and earnings per share close the statement.